Where should the "does this step need my go-ahead?" test live? The author of a video-subtitling pipeline in Go has been pasting it into individual cases of the switch that sorts events from a Claude Managed Agents session.

It can sit above the switch, written once. In the Anthropic Go SDK (under `client.Beta`), `stream.Current()` returns an `anthropic.BetaManagedAgentsStreamSessionEventsUnion`, and both `EvaluatedPermission` and `ID` are readable on that union value with no conversion. Every event is tested for an `ask`, meaning a tool call paused for the client's decision, and the same event then passes through `AsAny()`.

```go
for stream.Next() {
    current := stream.Current()
    if current.EvaluatedPermission == anthropic.BetaManagedAgentsAgentEvaluatedPermissionAsk {
        fmt.Println("paused call:", current.ID) // confirm using this ID as ToolUseID
    }
    switch event := current.AsAny().(type) {
    case anthropic.BetaManagedAgentsAgentToolUseEvent:
        fmt.Printf("\n[Using tool: %s]\n", event.Name)
    }
}
```